Chain-of-thought (CoT) prompting has Claude explain its step-by-step thinking. The evaluation answers in the Claude Cookbook guide "Retrieval augmented generation" (July 2, 2024) give two key factors for deciding whether to use it. One is whether the task requires in-depth thinking that a human would need to work through. The other is the latency implications of CoT. In the guide's recorded run, the Claude 3.5 Sonnet judge failed an answer from Claude 3 Haiku that covered latency but omitted the first factor.